**Letting users browse in Claude Desktop while keeping Claude off external pages**

An administrator restricting the Code tab's Browser pane has two outcomes to choose from. In one, neither users nor Claude can reach external sites, which is the job of `disableBrowserExternalNavigation`. In the other, people go on visiting external sites themselves while Claude's tools are unable to read those pages or act on them. Both choices reach beyond the Code tab and restrict the built-in browser in Cowork and chat as well. The managed setting for the second outcome is `browserExternalPageTools`.